Matched rigor is the rule for comparing a Managed Agents orchestrator-and-workers team with a solo frontier agent: both arms must be held to one fixed verification standard. The Claude Cookbook authors observed that a solo frontier agent left to its own judgment read far less, one source per fact, and came in cheaper than the team. That cheaper result is a different, lower-rigor product. Their solo control was therefore prompted to verify every fact from at least two independent fetches.